Giving `claude-opus-5-6` a shell takes one short line in Anthropic's orchestration mode example (Claude API, Python SDK), with no description to write and no input schema to design, because Anthropic defines the tool. Execution is the application's job: commands run on the local machine, unsandboxed, and can do anything the launching process is permitted to do. The line supplies only a type and a name, `bash_20250124` and `bash`:

```python
{"type": "bash_20250124", "name": "bash"}
```